"I own this organization, so why can't I switch Claude off here?" The chief technology officer of a veterinary clinic chain sends that message to the developer who manages Claude's Slack setup in code.

The developer's answer is Claude Tag read-only mode. While it is on, its rules apply to changes that people make by hand in claude.ai and Slack, and a refused change is refused even for an organization owner. Whether Claude is on (`enabled`) is one of the refused setting changes, so the executive's role makes no difference to the result.

The mode is part of the Claude Tag API, which is in beta and available to Claude Enterprise organizations only. Its beta header is `experimental-claude-tag-2026-10-21`. An organization on any other plan can't use this API.